With limited bench time, a structural biologist wants some sign that a designed fold is sturdy before making it. The developability checks reference of Binder Gauntlet, Anthropic's de novo miniprotein binder skill, lists stability and designability proxies. First, the monomer is re-predicted, giving pLDDT (prediction confidence) and RMSD (structural deviation) to the design. Second, the designed sequence is scored on the designed backbone by inverse-folding log-likelihood with ProteinMPNN/SolubleMPNN, plus an ESM-family language model's pseudo-log-likelihood if available. Third, the backbone is redesigned N times, reporting median sequence identity to the design and how many redesigns refold to the backbone. High recovery and many refolding alternatives indicate a designable, robust backbone. Sanity checks confirm that helix capping residues are present, with no buried unsatisfied polar side chains in the core and no large internal cavities.